Now and then, an HR onboarding bot calls its create-account function with nothing filled in, and a nameless employee record appears. The Java code streams Claude's reply, rebuilds it with `MessageAccumulator` (the Anthropic Java SDK helper that assembles the final message from stream events), and runs whatever tool call it finds.

An input of `{}` in the accumulated message is the clue. When tool input is cut off, or when it isn't valid JSON, it comes back as `{}`. The developer should make two checks on the message from `accumulator.message()` before executing anything: look at `stopReason()` to see why the reply ended, and look at the input itself to confirm that the fields the function needs, such as the employee's name, are present.